**Serving skills to Claude from Python**

A developer writing an MCP server in Python won't find a ready-made helper for skills in `mcp` 2.3.0, the MCP Python SDK. Claude still expects a skill-serving server to answer `skills/list`, `skills/get`, and `resources/read`, so the developer adds the Skills extension's methods by hand. The SDK's tool for adding them is its `Extension` class.